Checking on a submitted Claude Message Batch, reading its output and canceling it all require the same piece of information, an identifier for that batch. In the Anthropic Python SDK the identifier arrives at submission time, on the object returned by `client.messages.batches.create()`. It is the attribute `batch.id`, and it becomes the argument to `client.messages.batches.retrieve()`, `client.messages.batches.results()` and `client.messages.batches.cancel()`.

```python
batch = client.messages.batches.create(requests=requests)
batch_id = batch.id

current = client.messages.batches.retrieve(batch_id)
if current.processing_status == "ended":
    for result in client.messages.batches.results(batch_id):
        print(result.custom_id)
```